**Swapping in a newer version number and redeploying**

To stay current, a developer at a car rental company plans a shortcut. He will paste a newer chart version into the command he always uses for config edits and run it against the connection that links Claude to the fleet database.

That skips a stage. A new release of the Claude Enterprise MCP tunnel starts with the procedure "Upgrade to a new release", which verifies and prepares the release. Only afterward does that procedure hand over to the ordinary steps for applying a change, meaning the rollout of an edit to a running tunnel stack.

The order shows up in the deployment steps themselves. The `kubectl apply` method renders the chart with a version and digest that were verified, and with Argo CD the chart is set only after the upgrade's checks pass. He should therefore upgrade first and deploy second.